`client.join()` in the Zoom Meeting SDK for Web joins a webinar the same way it joins a meeting, according to the webinars reference in the Zoom plugin for Claude. The client is created and initialized first, and the webinar ID goes in `meetingNumber`. The `userEmail` field is required for registration, and `tk` carries the registrant token if registration is required.

```javascript
const client = ZoomMtgEmbedded.createClient();

await client.init({
  zoomAppRoot: document.getElementById('meetingSDKElement'),
  language: 'en-US',
});

await client.join({
  sdkKey: SDK_KEY,
  signature: signature,
  meetingNumber: webinarId,
  userName: 'Attendee Name',
  userEmail: 'attendee@example.com',
  passWord: password,
  tk: registrantToken,
});
```